An executive assistant in New York is arranging an immediate ride for her director, who always takes the same class of car. She has no need for a rundown of every choice and wants the estimate for that one class.

The Uber plugin for Claude accepts requests for a specific Uber product type. Its marketplace listing gives this example of the wording: "Book an Uber Black". Black is one of the ride options that the listing names, along with UberX, UberXL and Comfort. The assistant names the product in her request and provides the pickup and dropoff locations to get the estimate. The booking itself does not finish in Claude, because the plugin hands all ride requests off to the official Uber app to be completed.